Popping one participant's video into its own window is not possible when video elements are only regions within a single container, and each container offers just one rendering surface. The same Zoom Meeting SDK for Windows design also gives no raw frames, allows no custom filters or effects, and cannot feed a developer's own graphics engine. In return it needs less code, which suits rapid development and standard meeting apps that never touch pixels. The Meeting SDK (Windows) skill in the partner-built Zoom plugin attributes these trade-offs to the SDK-rendered approach, `ICustomizedVideoContainer`.